A voice assistant for a car repair shop reads aloud whatever Claude says after starting a parts-availability lookup. Now and then there's nothing to read: the response holds a tool call and the speaker stays silent.

The lookup runs through async tools on the Claude Messages API with `claude-opus-5-6`. The app answers the slow call at once with a `tool_result` whose `status` is `"running"`, and Claude then calls the wait tool:

```json
{ "type": "tool_use", "id": "toolu_02", "name": "wait", "input": { "timeout_seconds": 120 } }
```

Text that Claude writes before a `wait` call doesn't always reach the application as a `text` block. The code therefore shouldn't assume that such a response contains one. The application already keeps track of its running calls, since the API doesn't report them, so it can announce from its own records that the lookup is in progress.